**Q: My understanding is that reading one Zoom Contact Center disposition and listing all of them need different scopes. True?**

That's right, per the Zoom plugin's granular scopes reference in Anthropic's knowledge-work-plugins repository. Dispositions use the `disposition` resource and disposition sets use `disposition_set`. Each has four OAuth scopes: read for get, write for create, update, and delete. Getting a single disposition, for example, needs `contact_center:read:disposition:admin`. Listing is split out into its own scopes:

```
contact_center:read:list_dispositions:admin
contact_center:read:list_disposition_sets:admin
```

The first lists dispositions and the second lists disposition sets.